`max_items` is an optional Number argument on the `anthropic_beta_claude_tag_slack_workspaces` data source, which the public beta Anthropic Terraform provider uses to list Claude Tag's Slack workspaces. It sets the maximum number of items to fetch into the `items` list. A value of 0 does not mean an empty result: both 0 and an unset argument cause all items to be fetched.

```hcl
data "anthropic_beta_claude_tag_slack_workspaces" "first_five" {
  max_items = 5
}
```